The saas-msa-review skill in Anthropic's claude-for-legal repository includes auto-renewal among the items in its jurisdiction delta check, which tests playbook positions against a SaaS contract's actual governing law. It notes that California, New York (GBL §527-a) and Illinois (815 ILCS 601) have statutes with specific consumer/B2B notice requirements, and that other states vary. The entry carries the tag `[jurisdiction — verify]`, marking it as a point to be confirmed.